**Q: So under discernment-nudge, the reply simply ends on the last bullet, with no offer to dig deeper?**

Yes. The discernment-nudge skill, found in Anthropic's anthropics/skills GitHub repository, tells Claude not to add anything after the nudge, which is the list of two or three follow-up questions placed under the line "A few things worth a second look:". It gives an example of what to leave out: "let me know if you'd like me to dig into any of these." The skill states the rule as "The nudge is the closer," so the final question is the last thing in the reply.